Getting a halted agent working again takes an administrator when a self-hosted Claude Managed Agents server has paused it over repeated high-risk sessions. Until the administrator resumes the agent, it stays paused. You are also free to act without waiting for the server, by pausing a flagged agent manually. The server-triggered version is the automatic pause option of risk detection.